# How to run a first end-to-end test of Enterprise Managed Auth with Claude-issued assertions

With Enterprise Managed Auth, Claude presents a connector's authorization server with a signed identity assertion and receives an access token, so users skip OAuth consent. An assertion comes either from the customer's identity provider or from Claude. Begin with the Claude-issued kind, because the test organization can do without SSO, a verified domain and an identity provider.

**Before you start.** You need a Claude organization on a Team or Enterprise plan, and you must sign in as an Owner or Primary Owner. Your company's organization works, or you can create a Team organization just for testing.

1. Add your MCP server to the organization as a custom connector. A server that is already in the Connectors Directory should be added at a URL other than its listing's.
2. Open the connector and click **Set up** on the **Auto-connect** row. On a connector with tabs, look on the **Configuration** tab.
3. Under **Identity source**, select **Claude-issued**. The other choice, **IdP-managed**, is for identity provider-issued assertions, and its first step under **Setup guide** registers Claude and your connector in Okta.
4. Make your test workspace trust the issuer. If you have built express admin setup, click **Connect**. If you haven't, do it by hand: copy the **Issuer URL** shown in the setup and register it in the test workspace in your product. Where your product has an ID for the workspace, enter it in **Tenant ID**.
5. Click **Test connection** under **Connection status**.

Read the test output for the step that failed, the requests and responses Claude exchanged, and the decoded claims of the assertion.